**How does MCP's new release process get started, and when is the first chance for a proposal to be reviewed?**

SEP-3398, the Model Context Protocol (MCP) process proposal accepted on 2026-10-14, gives Core Maintainers two weeks from adoption to select the initial primary and secondary release managers. Those managers publish the transition calendar, the review meetings, and the exact freeze, beta, and release deadlines. The first Core Maintainer review window opens when the process becomes operational and closes at the calculated soft freeze of the March 2027 release; soft freeze is the cutoff, 2.5 months before release, by which included proposals must be Final and merged. Only meetings that allow the full agenda lead time and voting period are scheduled.